**Fractional seconds when rebuilding log entries**

Parsing a timestamp and printing it again can change its bytes, and entries in the beta Access Transparency transparency log use strings, such as timestamps and `reason_code`, exactly as the Claude Compliance API's Activity Feed serves them. Code that regenerates a time must emit RFC 3339 in UTC ending in `Z`, for example `2025-07-08T18:40:00Z`. The two timestamps differ in precision. Choosing the shortest of zero, three, six, or nine digits that loses no nanoseconds is the rule for `accessed_at`. Six digits, or none when the microseconds are zero, is the rule for `created_at`.